`requires_action` and `budget_reached` are two stop reasons that restrict input to a Claude Managed Agents (beta) session. The first means the session is waiting on the client, and the second means it is paused at its budget. In either state only settle events are accepted. A steering `user.message` (a nudge during an outcome, the session's rubric-graded goal) or a chained `user.define_outcome` (the next goal) gets a 400. Async tools relax this for steering messages, which are then usually accepted at `requires_action`.